**Change request: replacing the built-in roles with our authorization service**

*System:* self-hosted Claude Managed Agents.

**What changes.** Our own authorization service takes the place of the server's built-in roles.

**What it affects.** We currently rely on scheduled deployments, which launch an agent at set times and have the server open a new session for each run. We adopted them for repeating jobs such as the nightly report so that we wouldn't have to maintain a scheduler. The feature isn't available once a custom authorization service replaces the built-in roles. Existing scheduled deployments stop running at that point, and no alert announces it.

**Mitigation.** An external scheduler such as cron has to start each session instead. Those jobs should be ready before the switch.

**Inventory.** Record which credential created each scheduled deployment, because that credential set the access its runs have had so far:

- Created with a person's sign-in: the runs act as that person and have the default access of the `user` role. An administrator's sign-in gives no more than that.
- Created with the server API key: the runs have an administrator's access, and they have carried on through any replacement of the key.

**Entries not to migrate blindly.** A scheduled deployment goes on starting sessions in its creator's name after that person leaves or loses their role, until an administrator archives it. Some entries in the inventory may therefore belong to former staff. Archive each of those. Where a former colleague also held the server API key, review what was created with it, using `server` as the subject when listing.